An internal tools developer, Hana, maintains a client whose requests go through her company's Claude apps gateway. Her retry code treats every HTTP 429 response the same way. When a colleague has used up their spending allowance, the client keeps retrying and shows an unhelpful message.

Claude Code 2.1.333 (November 30, 2026) gave her a field to check. In that release, the gateway added an error code to the 429 response it returns when a user has reached their spend limit:

```
error.details.error_code: spend_limit_reached
```

Hana's handler can read `error.details.error_code` on a 429. When the value is `spend_limit_reached`, her client can stop retrying and tell the colleague plainly that their spend limit has been reached.